`Batches`, found under `client.Messages` in the Anthropic Go SDK, is the Go interface to Claude's Message Batches API. It corresponds to the HTTP endpoint `POST /v1/messages/batches`, which accepts Messages API requests and processes them asynchronously. Creating a batch, checking on it and reading its results all happen through methods on `client.Messages.Batches`. A batch that needs a beta feature goes through `client.Beta.Messages.Batches` instead.

```go
batch, err := client.Messages.Batches.New(ctx, anthropic.MessageBatchNewParams{
    Requests: requests, // []anthropic.MessageBatchNewParamsRequest
})
```